A command-line tool at a seed company lists its Claude message batches (requests grouped for batch processing). The operator should see one chunk of results, and the code should decide for itself when to fetch the next chunk.

Manual pagination in the Anthropic Java SDK gives that control. Page objects such as `BatchListPage` offer `items()` for the results on the current page, `hasNextPage()` to check whether more exist, and `nextPage()` to fetch the following page:

```java
BatchListPage page = client.messages().batches().list();
while (true) {
    for (MessageBatch batch : page.items()) {
        IO.println(batch);
    }
    if (!page.hasNextPage()) {
        break;
    }
    page = page.nextPage();
}
```

A "press Enter to continue" prompt fits just before the `nextPage()` call. When page boundaries don't matter, `autoPager()` fetches further pages automatically. The example uses JDK 25's `IO.println`, and earlier versions use `System.out.println`.